**Allowed hosts are not a substitute for other limits**

The allowed hosts of a Claude Managed Agents (beta) environment are one limit among several, and no limit stands in for another. Narrowing the host list does not stop the agent from using a credential on a host that you allowed. The agent loop, sandbox tools, web tools, vault secrets, session history and custom tools each have limits of their own.